**Answers that arrive after the thread is gone**

A freight quoting tool depends on a slow carrier lookup and on managers who approve actions late. Some lookup results are rejected with 400 and retried endlessly, while some late approvals look successful although nothing happened.

The tool uses workflow runs in Claude Managed Agents (beta), where a program written by the agent runs other agents in session threads that the server archives. Once a thread is archived, a tool result for one of its calls has no effect and can return 400. On that error, find the call's thread in the session's thread list. The call's event names it in `session_thread_id`. A status of `terminated` means the result came too late and should be dropped.

Late confirmations behave differently. A `user.tool_confirmation` that comes too late returns 200, and that status doesn't mean the tool ran. The interface shouldn't report an action as done from the 200 alone.